**Finding policy breaches and mismatched assumptions before committee**

A model may assume 8% revenue growth while the borrower guides to 4-6%, or a new equipment lease may push fixed charge coverage under its minimum. Surfacing exceptions of this kind is work that Claude can do once it has the underwriting workbook and borrower data from the S&P Global connector. Its brief states whether measures like debt service coverage (DSCR), funded debt / EBITDA, fixed charge coverage and current ratio pass or fail policy, which ones changed since the prior review, and which cells to inspect.